Same-day deployment replaced multi-day development cycles for people building apps on Base44, Anthropic's case study reported, describing the shift as one from weeks to hours. The case study credits the reduction in time between an idea and a working app to Claude's "first draft" capability. Base44 is a platform on which non-technical users describe an app in natural language, with Claude Sonnet chosen as the default model.